**Which key deletes an artifact in Claude Code**

Typing `y` or `n` stopped working as an answer when Claude Code asks to confirm deleting an artifact, a change made in 2.1.305 (October 20, 2026). Deletion takes the 2 key. Enter does not delete: like 1, it keeps the item, while Esc backs out. These keys apply to the delete confirmation shown by `/artifacts`.